The sandbox used by Claude's code execution and file creation feature is an isolated container, separate from the user's systems, in which Claude executes code and creates files. When network access is enabled, a potential risk exists: prompt injection or other attacks could theoretically trick Claude into sending data to external servers. Disabling network access reduces that risk for code in the sandbox, but connectors and artifacts can still send data.